`stream.mirrorVideo(true)` in the Zoom Video SDK for Web mirrors the user's own video, which the video-rendering guide in the Zoom plugin for Claude calls selfie mode. The guide awaits this call. A companion method on the same media stream, `stream.isVideoMirrored()`, returns the current mirror state and is called without `await`. Both operate on the `stream` object obtained from `client.getMediaStream()`.

```javascript
await stream.mirrorVideo(true);

const isMirrored = stream.isVideoMirrored();
```